Before going on leave, Henrik wants his deputy, who is already a member of the workspace, to become its admin. He prefers one terminal command to writing a program.

The Claude API's Update Workspace Member endpoint does this, since it sets a new workspace role for a user. Henrik puts the ID of the Workspace in `WORKSPACE_ID`, the deputy's User ID in `USER_ID` and his API key in `ANTHROPIC_API_KEY`, then runs:

```bash
curl https://api.anthropic.com/v1/organizations/workspaces/$WORKSPACE_ID/members/$USER_ID \
    -H 'Content-Type: application/json' \
    -H 'anthropic-version: 2026-10-21' \
    -H "Authorization: Bearer $ANTHROPIC_API_KEY" \
    -d '{
          "workspace_role": "workspace_admin"
        }'
```

The API key travels as a bearer token in the `Authorization` header, and the body sets `workspace_role` to `"workspace_admin"`. On success, the endpoint returns a `WorkspaceMember` object; the example 200 response shows `"workspace_role": "workspace_admin"`.